**We have accounts on both AWS and Google Cloud. Which Claude product fits a traced Managed Agents build?**

*My guess was Bedrock, since it's what we've always used, but we could go either way as long as client spans reach our collector.*

Bedrock isn't the match for this requirement. Each cloud has one offering where the Anthropic SDK's OpenTelemetry tracing is listed for Managed Agents: Claude Platform on AWS, and Claude Models on Google Cloud (Anthropic managed). Both cover all models.

Amazon Bedrock, Amazon Bedrock (bedrock-runtime), and Claude Models on Google Cloud (Google managed) list SDK tracing for the Messages API only. On either matching platform, SDK tracing records the requests your code sends, such as session events. The agent's model requests within the session are the job of API tracing.